A 400 validation error claiming that `compaction` isn't among the expected content block types points to a missing beta header, although the message never says so. It happens in Claude's on-demand compaction when a follow-up request includes the summary block but not the beta. The same omission on the summarization request itself is easier to diagnose, because that 400 states the parameter `requires anthropic-beta: compact-2026-09-04`. Both are fixed by sending `compact-2026-09-04` on the compaction call and on all requests that include the block.